Checking the installed SDK version comes first when a Zod-defined tool should stream its input as it is generated. Before release 0.136.0 of the Claude API TypeScript SDK (`@anthropic-ai/sdk`), the code spreads the tool that the helper returns and sets `eager_input_streaming: true` on the new object, as shown below. From 0.136.0 on, the flag is simply one of the options passed to the beta helper, `betaZodTool`.

```typescript
// before @anthropic-ai/sdk 0.136.0
const getWeather = {
  ...betaZodTool({
    name: "get_weather",
    description: "Get current weather for a location",
    inputSchema: z.object({ location: z.string() }),
    run: async ({ location }) => `72°F and sunny in ${location}`,
  }),
  eager_input_streaming: true,
};
```